The root-cause-capa skill in Claude for Manufacturing drafts the 8D, a corrective action report with sections D1 to D8, but does not fill in all of it. It populates D1–D5 and D7, and it leaves D6 and D8 as placeholders. For the customer pack, the skill applies redactions as a reviewable diff, and that diff is approved before anything leaves.